**Code review: onboarding notes for Claude Code in the terminal**

A teammate drafted these setup notes for new developers:

```
sudo npm install -g @anthropic-ai/claude-code
export ANTHROPIC_API_KEY=sk-ant-…
export CLAUDE_CODE_USE_BEDROCK=1
export CLAUDE_CODE_USE_VERTEX=1
claude
```

**Line 1: remove `sudo`.** Installing Claude Code through npm with `sudo` leads to file-permission problems later. The correct command is `npm install -g @anthropic-ai/claude-code`, and the notes should state that it needs Node 18 or later.

**Line 1: list the other installers.** Developers on macOS, Linux or WSL can run `curl -fsSL https://claude.ai/install.sh | bash`. Windows PowerShell users run `irm https://claude.ai/install.ps1 | iex`, and Homebrew users run `brew install --cask claude-code`. Add `claude --version` afterwards to verify the installation.

**Lines 2 to 4: pick one.** These lines belong to three alternative authentication methods, and the right one follows from how the organization provisioned access. With an Anthropic Console API key, keep line 2 and then run `claude`. With Amazon Bedrock, keep `CLAUDE_CODE_USE_BEDROCK=1` and add a step to configure AWS credentials before launching. With Google Vertex AI, keep `CLAUDE_CODE_USE_VERTEX=1` and add a step to configure GCP credentials. The draft omits both credential steps.

**Missing step: `/init`.** Have someone run `/init` inside Claude Code once per project. It creates `CLAUDE.md` at the project root, a file that records the codebase's conventions. Claude Code loads that file automatically whenever a session starts, so responses are tailored to the project. No other setup step is worth more.